No model takes scheduled deployments out of beta. Whether a team works on Claude Platform on AWS, on Claude Models on Google Cloud (Anthropic managed), or directly on the Claude API, cron-triggered agent sessions come through the beta Managed Agents API for all models. Access to them requires one beta header, `managed-agents-2026-04-01`.